# Questions and Answers: Defining "Done" in the Single Agent Loop Kit

These answers cover how the Baseline step of Anthropic's single-agent-loop-kit skill decides what an eval task grades. The kit scores a multi-agent system before and after each move toward a single agent loop.

**What does a task grade?**
It grades the outcome: what changed in the systems and what the user was told. It does not grade the path, meaning which agent or tool ran, because path checks break the moment the design changes.

**Who decides the expected outcome?**
Claude drafts what done means for each task, covering what should have changed and what the user must have been told. It shows the person a list with one line per task stating what that task grades, asks for corrections, ends its turn and waits.

**Why not let Claude settle it alone?**
The kit's reason is that a wrong expected outcome scores every later change against the wrong answer.

**What happens to the agreed list?**
The agreed set is the main metric, and it is recorded in `PLAN.md`.

**What if nobody can say what correct looks like?**
If nobody can state a correct outcome for the common requests, there is nothing to grade. This is one of two blockers the step names. The other is a system that cannot be run on a test request outside production, which leaves nothing safe to score against.

**What does Claude do when blocked?**
It states the problem plainly, writes it at the top of `PLAN.md` as what blocks the plan, leaves the audit as a reading of the code, and makes no change. In the kit's words, "A change without a score is an opinion."